From a terminal, cURL can call Claude Models on Google Cloud (Google managed), the Claude offering that Google operates in Agent Platform. From application code, there is SDK support for Rust, Ruby, PHP, Java, Go, C#, TypeScript and Python. A workflow that depends on the `ant` CLI won't carry over, because `ant` has no support for this offering. Such a workflow needs cURL or the Anthropic client SDK instead.